**hookSpecificOutput for a PreToolUse denial**

`hookSpecificOutput` is the top-level object in the JSON that a Claude Code PreToolUse hook prints when it decides on a tool call. PreToolUse fires before the call runs. To deny the call, the hook sets `hookEventName` to `PreToolUse`, sets `permissionDecision` to `deny`, states why in `permissionDecisionReason`, and exits zero:

```json
{
  "hookSpecificOutput": {
    "hookEventName": "PreToolUse",
    "permissionDecision": "deny",
    "permissionDecisionReason": "Don't push to main. Open a pull request instead."
  }
}
```